**A handover conversation about rate limit IDs**

Priya was taking over a Python script from Tomas. It adjusts workspace limits through the Claude Rate Limits API with an Admin API key.

```python
entry = client.organization.workspaces.rate_limits.update(
    "rlt_01NwFawrTvAijwqn8AjKVBPS",
    workspace_id="wrkspc_01JwQvzr7rXLA5AGx3HKfFUJ",
    limits=[
        {"type": "requests_per_minute", "value": 2000},
        {"type": "input_tokens_per_minute", "value": None},
    ],
)
```

**Priya:** The workspace is a keyword argument. What is the string before it?

**Tomas:** That is the rate limit ID, passed positionally to the SDK's `update` method on a `client` made with `anthropic.Anthropic()`. In our organization it identifies the Claude Opus 5.5 group, and Claude Opus 5.6 shares that group's limits.

**Priya:** Can I reuse it for the second organization we manage?

**Tomas:** No, the IDs differ among organizations. Look it up there. The organization endpoint gives it as the entry's `id`, and the workspace list endpoint gives it as `rate_limit_id`.

**Priya:** I listed a new workspace and the group wasn't in the response.

**Tomas:** By default that list shows only overrides, the values stored on the workspace, and a new workspace may have none. Call it with `include_inherited=true`, or `include_inherited=True` in Python, and you get the groups you can set limits for.

**Priya:** The first entry sets 2,000 requests per minute. Does `None` in the second mean unlimited input tokens?

**Tomas:** It means inherited. Python's `None` is `null` in the request body, which clears the override, so the organization's value applies to the workspace again.

**Priya:** And on a workspace that never had that override?

**Tomas:** Clearing a limiter type with no override changes nothing.